**My validation test asserts that any control with an `attestation` object is rated `passed`. It fails on real Compliance API Security posture data. Whose fault?**

The test's. The response keeps showing an attestation of a kind that it normally shows even when that attestation is not in effect. It then has a `state` other than `in_force` or `null`, and the control's `status` and `rating` are what they would be with no attestation. An abridged manual control looks like this:

```json
{
  "id": "oauth_conditional_access",
  "status": "not_attested",
  "rating": "not_attested",
  "attestation": { "state": "review_due" }
}
```

Limit the assertion to attestations whose `state` is `in_force` or `null`. An out-of-effect attestation of a kind that the response leaves out, such as Failed, stays `null`.